Only half of the job is wanted at a knitting pattern generator. Its Claude Platform workspace sends Sealed Safety Data, Transcripts and Safety Cases to an Amazon S3 bucket through customer-owned storage for Enterprise Frontier Safeguards (EFS, in beta). The developer wants the last two to stop arriving while the first continues.

The Claude Console has an option for this. On the workspace's Data retention page, under **Safety Case and Transcript storage**, the developer selects **Not copied to your storage** instead of switching away from the **Enterprise Frontier Safeguards** card.

The work ends there. Because the bucket still receives Sealed Safety Data, the remaining steps for retiring a bucket don't apply: the developer neither deletes the storage destination nor removes the IAM roles that give Anthropic access.